**Getting classifier review back after a model switch**

Suppose a Claude Agent SDK session left the `auto` permission mode and is now in `default` mode, which happens on Claude Code v2.1.299 and later when an unsupported model is selected. Bringing auto mode back takes two steps. Step one is changing to a model that auto mode supports. Step two is requesting the mode explicitly. TypeScript code does that with this call:

```typescript
setPermissionMode("auto")
```

Python code uses the equivalent:

```python
set_permission_mode("auto")
```